**Checking an answer afterward or limiting what it draws on**

Hallucinations, meaning answers without support in the input document, can be reduced at two different points. Sending another request that reviews what the first one returned catches them after the fact, and that extra request is called a verification pass. Telling the model to rely only on the supplied document, and to omit what training taught it, works within the prompt, and that is known as restricting outside knowledge. Both techniques appear in Claude Academy's Introduction to Evals course.